**Q: Two quick ones for Claude Code: is there a way to shut off slash commands entirely, and a fast way to flip MCP servers on and off?**

Both came in Claude Code 2.0.60, released December 6, 2025. For the first, that release added the `--disable-slash-commands` CLI flag, which disables all slash commands:

```bash
claude --disable-slash-commands
```

For the second, it enabled two forms of the `/mcp` command for quickly toggling MCP servers:

```
/mcp enable [server-name]
/mcp disable [server-name]
```

Keep in mind that the flag covers all slash commands. It isn't a selection of particular ones.